**How eSentire's Atlas Platform Investigates Threats with Claude**

eSentire is a medium-sized cybersecurity company based in North America. It sells managed detection and response (MDR) and protects millions of endpoints across thousands of customers worldwide. Its platform, Atlas, uses Claude to run autonomous threat investigations that draw on four kinds of telemetry: endpoint, identity, network, and cloud.

According to the eSentire customer case study on claude.com, Atlas runs Claude Opus 4.6 on Amazon Bedrock through the Agent SDK, a collection of tools for building agents on top of Claude Code. The design is multi-agent and mirrors how a senior analyst in a security operations center (SOC) works. Several sub-agents collaborate on each case, and they follow a structured analytical workflow that would take a senior analyst hours to replicate by hand.

Most of the work happens through tool calls. Over 12 months, Atlas ran more than 120,000 autonomous investigations across eSentire's full customer base, averaging 44 tool calls each. The calls covered these activities:

- querying threat intelligence
- correlating signals across SIEM (security information and event management) and endpoint telemetry
- analyzing identity activity
- reconstructing attacker behavior from process and network data
- connecting findings across workflows

People remain part of the process. eSentire's senior analysts review and act on every critical finding, which the case study describes as a trust layer that automation alone doesn't provide. Because the AI analyzes every signal in depth, the human team can spend its time on customer engagement, containment decisions, and remediation strategy.